The co-owner of a uniform supply business keeps her customer records tidy and worries that an AI assistant will pour dozens of new companies into them before she has looked at the list.

Under the lead-finder skill in Anthropic's Small Business plugin, Claude is told not to write to the owner's CRM, the customer relationship management system, without approval. It should state exactly what will be created, including the tag and the confirmation that nothing existing changes, and then wait for a yes. Creating the records and mentioning it afterward is listed as the wrong way.

The reason is the cost of reversal. The skill's example is a bulk import of 47 companies and 39 contacts into a live CRM. If the owner did not want it, that import takes hours to unwind, and there is no undo button she can reach.